**Q: Odd one: `access_transparency_not_approved` came back from the workspace where EFS is turned off. Did someone enable EFS there by accident?**

The error alone doesn't show that. If you offer Enterprise Frontier Safeguards (EFS) to your customers on Claude Platform, your workspace without EFS can return `access_transparency_not_approved` too.

The mix-up is understandable, because the code also belongs to a group of three approval errors. In a workspace with EFS on, Anthropic can refuse a request with a 400 error whose `error.details.error_code` is `storage_not_approved`, `human_review_exemption_not_approved` or `access_transparency_not_approved`.

So note which workspace handled the request before you troubleshoot. For the workspace without EFS, follow Anthropic's guidance for customers without EFS. For a workspace with EFS on, check the approval causes, such as a missing approved user profile ID.